**What's "chain-of-thought verification" with Claude? Which setting does it involve?**

It is an advanced technique against hallucinations (incorrect or context-inconsistent output) that relies on Claude's thinking feature. Use thinking with this setting:

```text
display: "summarized"
```

When an answer looks wrong, read the `thinking` blocks, which hold a summarized version of the reasoning. Reviewing them can reveal faulty logic or a bad assumption behind the answer. Suppose Claude reports a growth figure that doesn't match your spreadsheet: the summarized reasoning is where you would look for the mistaken step or premise.

What you review is a summary of the reasoning. The technique helps reduce hallucinations but doesn't eliminate them, so critical information needs validation regardless, above all for high-stakes decisions.